**Q: Someone published a quiz game made in Claude. Can I make my own version without messing up theirs?**

Yes, on Free, Pro, Max, and Ultra plans, if it's a legacy artifact (one made in a chat before September 16, 2026) that was published from a chat. Your version is separate, so the original is unaffected.

1. Open the published artifact and click "Copy" to get its code.
2. Paste the code into a new chat and describe your changes, for example: "Here's the code for a quiz game. Change the questions to be about movies and add a timer."
3. Refine the result like any artifact of your own.

Do this only with artifacts from people you trust. You're pulling someone else's code and content into your chat, so treat it like a file from an unknown sender.